**Delete role**

"Delete role" is an option in the menu button of any custom role on a Claude Enterprise plan. Selecting it removes the role's permissions from all groups the role was assigned to. Members in those groups lose the permissions that the role granted, unless another role in their chain, meaning the roles they hold through their groups, also grants them.